`modelDiscoveryEnabled` ("Model discovery") is a boolean key in Claude Desktop on 3P, available since 1.8089.0 and on when unset. It fills the model picker automatically from the provider at launch. Turn it off if the network cannot reach the inference provider's model-list endpoint. With it off, the `inferenceModels` list becomes required, and its entries must be full model IDs, because tier aliases such as `sonnet` need discovery.